**Can I disable deletion protection in the same apply as a replacement?**

*Experienced Terraform user here. I need to replace a resource managed by the Anthropic provider, and it has `deletion_protection` turned on. My plan was one commit that flips the flag and forces the replacement. Fine?*

Split it up. With the Anthropic Terraform provider, turning protection off needs an apply of its own, before anything is destroyed or replaced. The order is:

1. Set `deletion_protection = false`, and apply with no other change.
2. Destroy or replace the resource.
3. If you replaced it, set `deletion_protection = true` again, and apply.

Since you're replacing and not just destroying, step 3 applies to you. It turns protection back on after the replacement.